For a warehouse scheduling tool, a developer keeps a lookup table that guesses how many tokens Claude should spend reasoning on each kind of shift puzzle. She is moving to a current model and wonders whether the table should come along.

On Fable / Mythos 5/5.1/5.2, Opus 4.6+, and Sonnet 4.6+, the recommended form of extended thinking (reasoning before the answer) in the Claude API is adaptive thinking. It takes the place of a fixed `budget_tokens` number, which is removed or deprecated on these models. In the TypeScript SDK:

```typescript
const response = await client.messages.create({
  model: "claude-opus-5-6",
  max_tokens: 16000,
  thinking: { type: "adaptive" },
  messages: [{ role: "user", content: "Plan Tuesday's shifts for six pickers." }],
});
```

The request carries no token figure for thinking, so the lookup table has nothing to feed and can be deleted.